**Building an inventory of a Claude Tag Bundle's domain entries**

An inventory of allow and block entries can record whether each one is read-only, when it was added, when it last changed and whether a further condition limits it. Responses from the Claude Tag API (beta, Claude Enterprise organizations only) supply all four. The boolean is `read_only`, and the RFC 3339 times are `created_at` and `updated_at`. The Common Expression Language (CEL) condition on the request is in `match.condition`, which can be read but not set through the API and is `null` if absent.